**Telling an API error apart when it arrives after the stream opened**

*So `create_stream(params).accumulate().await?` succeeds, some events come through, and then the Claude API reports a problem. In Rust, how does my handler recognize that case, and can it learn anything more about the error?*

Look for `anthropic::StreamError::Event`. That is how the Claude API Rust SDK represents an API error that occurs in the middle of a stream, and it offers a `kind()` method you can call to inspect the kind of error. Don't wait for recovery after you see it: the SDK makes no retry once a stream has started, so any further attempt has to come from your application.